Repeating a tool call that runs for minutes or longer is an unwelcome way to recover a lost result, yet before tasks it was the only option for a Model Context Protocol (MCP) client. No explicit request existed for fetching the result of a completed call, so a dropped result forced a second call to the same tool. This limitation was one of the motivations set out in SEP-1686, "Tasks", created on 2025-10-20.